**Question:** What exactly does `read:compliance_user_data` let a key see, and can the same scope remove things?

**Answer:** In the Compliance API, `read:compliance_user_data` covers seven endpoint families: chats, files, projects, project attachments, sessions, users, and group members. It doesn't authorize deletes. For those, the key also needs `delete:compliance_user_data`. Both scopes go on a Compliance Access Key, which the primary owner or an organization owner creates in claude.ai. A Console Admin API key gets a 403 from these endpoints. One boundary is easy to miss: group members fall under `read:compliance_user_data`, while the groups endpoints belong to a different scope, `read:compliance_org_data`, along with organizations, roles, and effective organization settings.